Code with `cache_control` markers can look correct in review while the Claude API prompt cache goes unread, since a change to the model, the tools, a request setting or earlier history can restart the cache. The trustworthy evidence of hits is therefore the usage data and not the source code. Should cache reads decline with nothing obvious to explain it, the feature that reveals what changed is cache diagnostics.